**Who can authorize a Zoom scope**

*Some Zoom scopes end in `:admin` or `:master`, others don't. Does the ending change anything?*

It decides who is allowed to authorize the scope. The Zoom plugin's zoom-oauth skill describes three levels:

- No suffix (user-level): any user can authorize it.
- `:admin`: an admin role is required.
- `:master`: the account owner is required (multi-account).

In practice, an app meant for ordinary users to approve on their own fits scopes without a suffix. Once it asks for an `:admin` scope, someone with an admin role has to authorize it, and a `:master` scope needs the account owner. The skill covers these levels further in its Scopes Architecture document.